**Typewriter-style output for a Claude Managed Agents session: possible?**

Yes, through event deltas, which Claude Managed Agents added to session event streams on June 30, 2026. They were opt-in. You asked for them by adding the `event_deltas[]` query parameter to the session's stream request:

```
GET /v1/sessions/{session_id}/events/stream
```

With the parameter set, the stream sent `event_start` and `event_delta` events that previewed an agent message's text while it was being generated. Those are what you render for the typing effect. They were a preview only: the complete `agent.message` event still arrived afterward, so your client can replace the previewed text with the finished message once that event comes in.